**Does the Skill need to define "win rate"?**

It does not, if Claude already knows the term, and a definition of that kind is an example of the unnecessary explanation that can slip into a drafted `SKILL.md`. The developer reads the draft for such passages and tells Claude A, the instance that wrote it, to remove the win rate explanation on the grounds that Claude knows it already. In the workflow for creating an Agent Skill, this pass is the review for conciseness.